**Claude's first draft of my email came out bland and way too formal. I assume that means it just can't do this kind of writing and I should give up?**

That conclusion comes too early. Claude's first response is best treated as a starting point, and iteration is key to getting good results: you refine the draft through conversation. Generic responses and the wrong tone are both common problems, and both can be fixed by giving Claude more specific context.

Reply in the same conversation with the details that were missing. You might write, "This goes to a colleague I've worked with for years, so make it casual, and mention that the deadline moved to Friday." Read the revision, then refine again if needed.